One way to tell the Claude API who is calling is to create a secret yourself and include it in every request. That secret is an API key. Which kind you need follows from the task. Work such as sending messages to Claude takes a Developer API key, while managing or reporting on the organization takes an Admin API key. These are the two kinds, both named after what they mainly do, and only the first can call Claude.